A sales leader who wants a quick reading of how the team fares against each rival can ask Claude for a competitive intelligence dashboard. Win rates against every competitor can appear next to each other for comparison. Recurring patterns, such as "Security hooks early, decisions turn on 'more customers' + 'too simple'", can be highlighted with data on how often they occur. A card per competitor can list win rate, trend direction, average deal size and sales cycle. Claude gathers these elements on the dashboard's overview page.